**I'm lost in the memory part of Claude Managed Agents. Stores, memories, versions: how do they nest in the SDK, and what can each one do?**

There are three levels under `client.beta`, and each deeper level has fewer methods:

```
memory_stores                  create retrieve update list delete archive
memory_stores.memories         create retrieve update list delete
memory_stores.memory_versions  list retrieve redact
```

A store can be deleted or archived. An individual memory can be deleted but has no `archive`. A memory version has neither `delete` nor `archive`, and offers `redact` alongside `list` and `retrieve`.

In Go, the levels are `MemoryStores`, `MemoryStores.Memories` and `MemoryStores.MemoryVersions` under `client.Beta`. Memory store calls use the `agent-memory-2026-07-22` beta header, which the SDK sets for you.